`/comps`, `/dcf`, `/earnings`, and `/one-pager` are Skills you can use after adding Anthropic's financial services plugins to Claude. Each takes arguments shown in brackets:

```
/comps [company]
/dcf [company]
/earnings [company] [quarter]
/one-pager [company]
```

`/comps` runs a comparable company analysis. `/dcf` builds a discounted cash flow valuation model. `/earnings` generates a post-earnings update report and is the one of these four that also takes a quarter. `/one-pager` creates a one-page company profile.